An engineer at a language-learning company discovers that a colleague scheduled deletion of a KMS key, and that this key encrypts the Amazon S3 bucket Anthropic writes to. He cancels the deletion, but writes keep failing.

Cancelling was only the first of two steps. For customer-owned storage under Enterprise Frontier Safeguards (EFS, beta on Claude Platform), the repair goes like this:

1. Cancel the deletion before the waiting period ends. That period was chosen at scheduling and is 7 to 30 days.
2. Enable the key, because AWS leaves it disabled after the cancellation.

He still needs to do the second. Had the waiting period run out, AWS KMS would have deleted the key, and nobody could read what it encrypted.